**Why an unrecognized browser config key is rejected**

A key that does not name a member tool of `browser_toolset_20260801` is rejected by the Claude Messages API when it appears in that toolset's per-member configuration. The reason is that the configuration's fields already list the full membership for this toolset version. Leaving a key out has a different result: the tool it would name runs with its defaults. Any member may be used as a key. These rules define `BrowserToolsetConfigs`.